A travel concierge keeps each customer's chat in a message thread and wants backup models only on turns that look likely to be declined. It also streams an automated tool loop for bookings.

Server-side fallback on the Claude API (beta, header `server-side-fallback-2026-07-01`) doesn't permit that selective use. Within message threads, the `fallbacks` field goes on every request of a thread or on none of them. Two more thread behaviors affect the design: a turn written by a fallback model is not stored, and the API might skip a fallback model.

The booking loop uses the tool runner, which works with `fallbacks` when streaming is off. A stream can fail after a fallback, so the concierge should run that loop without streaming when it sends `fallbacks`.